A furniture retailer's developer is asked to generate long catalogue copy with Claude. She will experiment from her terminal against the Claude API, while the production job will run on Microsoft Foundry. She wants to know whether one sign-in covers both.

It does not, because credentials for Resumable Messages (beta on both platforms, header `resumption-2026-10-08`) depend on where the request goes. On the Claude API she can sign in interactively with the CLI, and her requests take their access token from that sign-in. Other credential types are available there as well. On Microsoft Foundry, as on any cloud platform, requests use that platform's own credentials. Cloud platforms also come with rules for this feature that she should read before deploying, since some of them prevent a lost resumption token or a higher cost. These checks apply even when the SDK resumes automatically.